**I want total thread effort, meaning every thread's working time added together. Does a Managed Agents session report that anywhere?**

Yes, read `active_seconds` on the session's `stats` object. In Claude Managed Agents (beta), `stats.active_seconds` sums each thread's own active time, so periods when threads overlap are added for each thread.

Be careful, because the session's `usage` object has a field with the same name and a different definition. `usage.active_seconds` measures how long at least one thread was running and counts overlap once. Two threads that run side by side for the same 60 seconds add 120 to the `stats` figure and 60 to the `usage` figure. Runtime cost is priced on `usage.active_seconds`, so keep the `stats` value out of cost calculations.